**Q: I seem to remember that Anthropic's sample maintainer notes for slash commands say to keep secrets out of the command file. Did I get that right?**

Yes. The sample MAINTENANCE NOTES comment in the plugin-dev plugin's command-development skill, found in the anthropics/claude-plugins-official repository, has a security section that records three practices, and "No credentials in command file" is one of them. The other two are validating all inputs to prevent injection and limiting Bash access with `allowed-tools`, a field in a Claude Code command's YAML frontmatter. The section reads:

```markdown
SECURITY CONSIDERATIONS:
  - Validates all inputs to prevent injection
  - Uses allowed-tools to limit Bash access
  - No credentials in command file
```

The skill's complete command template shows the field in use as `allowed-tools: Read, Bash(git:*)`.